Claude Opus 5.6 supports mid-conversation `role: "system"` messages, the operator instructions appended to `messages[]` in the Claude API, with one caveat. When such a message comes after tool results, Claude Opus 5.6 might ignore it unless the message names its source. The application's own text should therefore begin with an attributing line, for example "This app received the following while you were working."